**Business Associate Agreement (BAA) with Anthropic for Claude**

A Business Associate Agreement (BAA) with Anthropic is what an organization covered by HIPAA needs before protected health information (PHI) goes into Claude. This applies to a clinic, a health plan, or an organization that handles health records for a clinic or health plan. Anthropic makes the BAA available with the HIPAA-ready configuration on Claude Enterprise plans. The Claude Team plan doesn't offer it, so Team organizations keep PHI out of Claude.